An airline baggage-rules bot resends the same long policy text with every question, so its developer turned on prompt caching in the Claude API. He fired his test questions all at once, saw cost per task rise, and drafted a revert.

The test measured the wrong thing. Cache writes are billed at 1.25x, and a sample dominated by writes makes caching look like a regression even though it is a free win, meaning a change that lowers spend without lowering output quality.

A valid reading needs a warm cache. He should send the sample sequentially, one request after another, leave the first request out of the figures, and measure from the second request onward. Those warm numbers are the ones to compare with the previous configuration when deciding whether to keep the caching diff.